The multilingual best practices for Claude come to three items. First, provide clear language context by stating the input and output languages. Second, use native scripts instead of transliteration. Third, consider cultural context, since communicating well often takes regional awareness beyond pure translation. These three sit alongside Anthropic's general prompt engineering guidance, which applies to multilingual content too and further improves output quality.